**Eval scores made incomparable by the cost ceiling**

Running a Claude Code plugin eval with a spending limit can leave a run without its judge-model graders:

```bash
claude plugin eval . --json results.json --max-cost-usd 20
```

A run whose judge graders were skipped by the ceiling has a score that can't be compared with others. The `claude plugin eval` JSON marks these runs by setting `cases[].arms.with[].skippedPaidGraders` to `true`.